A style checklist at a payroll software company rewards two things in third-party Java libraries: simple data holders and methods that declare their failures in the signature. Scoring the Claude client against it, a reviewer marks both boxes as missed and asks whether this is an oversight.

Both omissions in the Anthropic Java SDK are intentional. Data classes are avoided because adding a new field to one is not backwards compatible, and the SDK does not want a breaking change each time a class gains a field.

Checked exceptions, the kind Java forces callers to catch or declare, are left out for four reasons. Handling them is verbose. They encourage dealing with errors at a level of abstraction where nothing can be done. Because of the function coloring problem, they are tedious to propagate, and for the same reason they work badly with lambdas. Kotlin omitted them as well.